**A checklist that stops growing**

Diego keeps a release checklist in a panel just above the Claude Code prompt. The panel got taller as he added items, then stopped, and now the last steps need scrolling. He has been merging steps to make them fit.

The panel is a `Pane` drawn by his mod (a Claude Code plugin with hooks) in a `ui.render` hook. When a `Pane` sits above the prompt, `e.props.placement` is `'inline'`. In that placement the pane grows with the tree up to a limit, and `bodyRows` is that limit. A tree taller than the pane scrolls as a whole, which is what Diego sees.

```js
if (e.props.placement === 'inline') {
  const limit = e.props.scroll.bodyRows
}
```

To ask for a different limit, he uses the `rows` field of `$.ui.open`. With `'dock'` placement, `bodyRows` instead means the rows the pane has for the tree.